**Q: I've been treating `isLocalDevMcpEnabled: false` as a kill switch for everything that runs locally in third-party Claude Desktop. What does it really stop?**

Less than everything. In third-party deployments (Claude Desktop on 3P), `false` stops plugins' bundles and plugins' local MCP servers. In Code, it also stops users' and projects' local servers. Hooks, language servers and org-plugins servers, meaning those from the device's org-plugins directory, still run. Be aware that whatever the stopped servers check may pass.

When `false` comes from MDM (device management), local `managedMcpServers` entries are limited to the MDM profile's own. The key defaults to `true` and dates from version 1.2581.0, and Claude Code managed settings usually win without `parentSettingsBehavior: merge`.